Sessions started by a cron schedule on Claude Platform on AWS are created under an identity from your own AWS account: an IAM role, used on every run. For Claude Managed Agents scheduled deployments (beta), that role needs one `aws-external-anthropic` action and two STS actions. Allow `sts:GetWebIdentityToken` and `sts:TagGetWebIdentityToken` together with `aws-external-anthropic:CreateSession`. This set makes up the role permissions for the role named in the agent's `execution_identity`.